**When an admin has to act before a Claude Code channel loads**

On Team and Enterprise organizations, Claude Code channels (research preview MCP servers that feed external events to Claude) need explicit enabling. The organization admin is the person who does that, and even a developer testing with `--dangerously-load-development-channels` remains subject to the `channelsEnabled` policy. The sign that this step is still missing is the text "blocked by org policy" appearing when Claude Code tries to load the channel.